# Worked example: checking a Claude Code plugin against 2.1.299

Suppose a team ships a Claude Code plugin containing a skill and a mod that renders a panel. After moving to 2.1.299, released October 14, 2026, the team works through four findings.

**First finding: the skill is not offered.** Its folder name contains a `>` character. The release stopped offering skills and commands whose file or folder name has `<`, `>`, or hidden, direction-changing or blank-like characters, until they are renamed. It also began ignoring a `name:` that has such characters. The team renames the folder.

**Second finding: the skill's own hook misses the first prompt.** The skill declares a `UserPromptSubmit` hook in its front matter. As of 2.1.299, that hook first ran on the prompt following the one that invoked the skill. The same release made `UserPromptSubmit` hooks run before a skill or custom slash command expanded, which meant a blocking hook also halted the shell commands embedded in it.

**Third finding: two failures in `claude plugin test`.** An exact-tree assertion on `ui.render` output fails because each mod's Box or Text root started carrying a field that names the mod:

```
part: { plugin }
```

The expected tree has to include it. The other failure is a slow `$` method that the mod serves. The test command began failing such calls after ten seconds without an answer, as a session does.

**Fourth finding: eval runs use the Agent tool.** The team wants it excluded. `claude plugin eval` gained the `--disallow-tools` flag and a `disallowed_tools` case field, both of which keep specific built-in tools, Agent among them, out of eval runs.